More accurate, consistent and trustworthy results from AI agents, across analytical and agentic workflows, are the benefit that one Claude marketplace listing claims for keeping business context current. An organization's data and business logic change, and the listing says the context provided to agents remains synchronized as they do. The claim comes from the listing for Jedify, a plugin that offers a governed context layer over an organization's data and knowledge.